**Q: A friend texted asking me to bring dessert to a potluck. Could Claude go from that text to a finished shopping list, or is that asking too much?**

That job fits well, provided Messages and Notes are connected through the extensions of Claude for Desktop on a Mac. Point Claude at the message thread and it locates the relevant conversation, searches the web for options, and writes a structured note into your Notes app.

Tell it your constraints in the request. For example: about 15 people, impressive but not too complicated, travels well, and can be made Friday night. Then ask Claude to save the recipe and a shopping list grouped by store section, plus any technique tips. The result is a note with ingredients sorted by area of the store and a step-by-step recipe below.